**Q: How should links be handled in a report from the initiating-coverage skill, and what about paywalled data that readers can't just open?**

A: Clickable hyperlinks are mandatory under the skill's quality checklist in anthropics/financial-services, and no raw URLs may be displayed anywhere in the initiation report. SEC filings link to the EDGAR viewer, earnings transcripts to Seeking Alpha or company IR (investor relations), press releases to the company IR page, and presentations to PDF URLs. Industry reports are linked if publicly available. Subscription data such as Bloomberg or FactSet is noted as "(subscription required)". As a final check, 3-5 sample hyperlinks are tested with Ctrl+Click to confirm that they work.